Everything looks finished for the security team behind a password-manager app: the organization is approved for the Cyber Verification Program, which gives approved organizations more access, and its Google Cloud project is linked, meaning that it has proved it administers the project. Still, the extra access hasn't appeared.

The remaining switch is **Access on linked accounts**, on the Cyber Verification Program's page in the Verification Portal. The program has access levels, and an approved organization turns them on there for each linked AWS account or Google Cloud project.

Three things can affect the step. The portal can ask for billing details first. A change can take some time to reach the account, so an immediate test may be too early. With Enterprise Frontier Safeguards (EFS), some platforms need different steps, so such teams read "Use the Cyber Verification Program with Enterprise Frontier Safeguards" beforehand.